A regular participant who has been placed in a breakout room enters it without naming the room, in an app built on the Zoom Windows Meeting SDK. The join call has no room ID argument and hands back a bool for success. That call is `JoinBo()` on `IBOAttendee`, the Attendee role's interface, and the same interface reveals the assigned room's name through `GetBoName()`. The Zoom plugin's breakout rooms example reports an error and stops if the attendee pointer is null.

```cpp
if (!attendee) {
    std::cerr << "[BO] ERROR: No attendee role" << std::endl;
    return;
}
const zchar_t* roomName = attendee->GetBoName();
bool success = attendee->JoinBo();
```